"Your render notes are being prepared" is the email an architecture-visualization service sends when its agent picks up a job. Since the last refactor, jobs finish but that email never goes out. The mailer fires on seeing the job change from waiting to working.

The refactor moved the first message into `initial_events`, the events passed while creating a Claude Managed Agents session. A non-empty array starts the agent loop in the same call, so the session is created directly in `running` and never passes through `idle`. Code waiting for an `idle -> running` transition waits forever. The signal to use is `status` on the create response, shown here in Python:

```python
session = client.beta.sessions.create(
    agent=AGENT_ID,
    environment_id=ENVIRONMENT_ID,
    initial_events=[
        {"type": "user.message", "content": [{"type": "text", "text": "Write the render notes."}]},
    ],
)
started = session.status == "running"
```